**Restoring model access after a migration**

Model settings and custom roles built in a Claude Enterprise organization don't travel to Claude Desktop on a third-party provider (3P). They remain where they were, so an admin has to define again which models people can use. If one group should see a shorter list than others, an Enterprise Admin Console policy can narrow the choices for that group. The list that users see in the app's model picker is drawn from the `inferenceModels` setting.